**How to complete the closing exercise of AI Capabilities and Limitations**

The final lesson of Claude Academy's AI Capabilities and Limitations course, Next Steps, includes an exercise called Your Commitment. Its aim is one concrete change to your AI practice this week.

1. **Get out your task list.** Return to the list of tasks that you worked with in Lesson 1 of the course.
2. **Place each task.** The course describes AI through four properties, each a continuum. For every task, jot down where it lands on each property's continuum. A quick gut-read is all that the exercise asks for.
3. **Note possible mitigations.** Beside each task, record what mitigations it might need.
4. **Narrow to one task.** The commitment covers a single task from the list.
5. **Choose one change.** The course suggests four kinds:
   - a verification step
   - a standing-context setup
   - a checkpoint
   - a habit of stating the goal and not just the format
6. **Write it down.** Recording the change is part of the exercise.

Steps 2 and 3 are practice in calibrated trust. The course uses that term for finding a task's position on each continuum and then fitting your verification and context habits to that position. The notes from those steps give you a basis for the choice in step 5.

Two reflection questions follow the exercise. One asks for the single biggest shift in how you think about AI behavior since Lesson 1. The other asks which of the 4Ds, the human competencies of the 4D Framework, feels most immediately sharpened by what you learned.